**`/clear` and `/resume` in Claude Code**

`/clear` starts Claude Code fresh and is the command to use when switching to unrelated work. It matters for cost because stale context wastes tokens on every subsequent message. In the terminal, `/clear` accepts a name for the session being left, and `/resume` returns to that session later:

```text
/clear <name>
/resume
```